Placeholders written late one night are still in a wedding-planning platform's setup. Its three instruction folders for Claude are summarized as `Helps with documents`, `Processes data` and `Does stuff with files`, and a request about vendor contracts could match any of them.

Those three lines are exactly the kind of vague description to avoid in Agent Skills, the Claude Platform feature that stores task instructions in a `SKILL.md` file. Claude uses a Skill's `description` field for selection, so it must carry enough detail for Claude to determine when that Skill applies. Detail in the body of `SKILL.md` comes later, because Claude reads the body only when the Skill becomes relevant.

The fix states the task and its triggers:

```yaml
description: Summarizes vendor contracts and lists payment dates. Use when the user mentions caterers, venues, deposits, or contracts.
```